Dmitri's warehouse agent asks for a lookup and goes quiet, and his script sometimes answers the same request twice. His event loop needs some bookkeeping.

In Claude Managed Agents (Anthropic Python SDK, beta surface), he stores each `agent.custom_tool_use` event by `ev.id`. When `session.status_idle` arrives with stop reason `requires_action`, `event_ids` lists the calls to answer, and the stored event supplies `name` and `input`. A set of answered IDs prevents duplicates. The loop ends on `end_turn` or `session.status_terminated`. Here `stream` is the open event stream, and `run_tool` and `send_result` are Dmitri's own functions; the second posts a `user.custom_tool_result` event.

```python
tool_use_events, responded = {}, set()
for ev in stream:
    if ev.type == "agent.custom_tool_use":
        tool_use_events[ev.id] = ev
    elif ev.type == "session.status_idle" and ev.stop_reason:
        if ev.stop_reason.type == "requires_action":
            for event_id in ev.stop_reason.event_ids:
                if event_id in responded:
                    continue
                tev = tool_use_events[event_id]
                send_result(event_id, run_tool(tev.name, tev.input))
                responded.add(event_id)
        elif ev.stop_reason.type == "end_turn":
            break
    elif ev.type == "session.status_terminated":
        break
```